**So if I ask for an unlisted tool, `build-connector` checks for an existing connector and falls back to Zapier? No custom API code?**

Correct, according to how the business-pulse skill in Anthropic's small-business plugin describes it. `build-connector` is the skill that Claude is told to offer when an owner wants the business pulse, a one-page business snapshot, to use a tool that isn't connected or listed. It follows a fixed order. First it checks the connector directory. If the tool isn't available that way, it connects the tool through Zapier. The business-pulse skill describes it as "never hand-building against a raw API," which rules out writing a custom integration directly against the tool's API.